When a team's practice profile records that no AI review tool is used, all diligence work in Anthropic's corporate-legal plugin (`claude-for-legal` repository) runs directly through `diligence-issue-extraction`, and the `ai-tool-handoff` skill does nothing. Otherwise, the "AI-assisted review" part of `~/.claude/plugins/config/claude-for-legal/corporate-legal/CLAUDE.md` supplies what a handoff needs: which tool the team has (Luminance or Kira), which clause types it handles, how far its output is trusted (use as-is, spot-check or full re-review), and who loads documents and who quality-checks the results. Those are the entries `ai-tool-handoff` consults as its context.